Which address goes where? A developer wiring up outbound calls for a sports-statistics agent sees two address settings for the egress gateway of self-hosted Claude Managed Agents and nearly pastes the same value into both. The gateway is the proxy that sandboxes use to reach public hosts, and the two settings describe different connections.

`egress.gateway_listen` (env `CMA_EGRESS__GATEWAY_LISTEN`) belongs to the server. It is the address of the server's second listener, which serves only the gateway. Its default, `:8410`, listens on every interface.

`egress.gateway_proxy_address` (env `CMA_EGRESS__GATEWAY_PROXY_ADDRESS`) points at the gateway. It is the `host:port` at which sandboxes reach the gateway's proxy port. It has no default and is required, so the developer must fill it in.

Both can be set only alongside `egress.gateway_enabled: true`. Without that, setting either one stops the server from starting.